`## Instructions` and `## Examples` are the two subheadings in the template body of `SKILL.md`, the file every Agent Skill requires. They follow the closing `---` of the YAML frontmatter and a top-level heading, `# Your Skill Name`. The first holds clear, step-by-step guidance for Claude to follow. The second holds concrete examples of using the Skill.

```markdown
---
name: your-skill-name
description: Brief description of what this Skill does and when to use it
---

# Your Skill Name

## Instructions
[Clear, step-by-step guidance for Claude to follow]

## Examples
[Concrete examples of using this Skill]
```